Half a day into writing a polling loop in TypeScript, a developer of a comic-book lettering tool stops to ask whether someone has already built the program that fetches agent jobs and runs their commands on his hardware.

For Claude Managed Agents self-hosted sandboxes (beta), that program is called an environment worker, and prebuilt ones exist. The `ant` CLI ships one, started with `ant beta:worker poll`, and so do the Python, TypeScript and Go SDKs. His TypeScript codebase can use the SDK's worker and drop the loop. If he would rather run on a sandbox provider, companies such as Cloudflare, Daytona and Modal publish their own platform guides.

One platform changes the answer: on Claude Models on Google Cloud (Anthropic managed), you write your own worker, which calls the Environments Work endpoints.